Priyanka runs a two-person software studio and watches every recurring expense. Her business partner wants to add automatic memory to their Claude Code setup, and she asks what it would cost each time a session gets stored.

For the Remember plugin, the listing on the Claude marketplace gives a figure: "Typical cost is less than $0.01 per session save." That is under one cent for each save, and the listing presents it as a typical cost. A session save is part of the plugin's automatic routine, in which Claude Code sessions are captured, extracted and filtered, and then summarized by Claude Haiku into daily buffers. Since the figure is stated per save, Priyanka can estimate the studio's spending from how many session saves she and her partner expect to generate.